# Worked example: reading one attestation from the security posture endpoint

A request to the Claude Compliance API's `GET /v1/compliance/organizations/{organization_id}/security_posture` returns `comments_status` `not_permitted`, and one of its security controls holds this `attestation` (the timestamp is illustrative):

```json
{
  "attested_at": "2025-03-01T09:00:00Z",
  "attested_by": null,
  "comment": null,
  "state": "review_due"
}
```

**Is it in effect?** No. Attestations keep being returned after they lapse, so `state` decides. `review_due` means that the end date, also called the review date, has come. `check_passing` (the automatic check passes) and `setting_changed` (the automatic check fails on a value other than the one whose risk was accepted, or after the accepted risk was recorded as ended) are also not in effect. Only `in_force` is. The API never sends a null `state`, and unknown values are read as not in effect.

**Who attested?** This key cannot tell. `not_permitted` means it holds neither `read:compliance_user_data` nor `read:org_audit`, which nulls every `attested_by` and `comment`. When present, `attested_by` has `type` `user_actor` and a `user_id` prefixed `user_`. It is also null if showing who attested is not enabled for the organization, if the account was deleted, or while Anthropic holds back who attested for every organization.

**Was there a comment?** That is unknown here. Under `comments_status` `available`, null would mean no comment exists or the attestation was saved moments ago. Under `not_enabled`, the endpoint returns no comments for the organization. The remaining values are `requires_organization_key` and `unavailable`, the fallback reading for unknown ones. A returned comment has at most 2,000 characters and is the last saved text, possibly including an earlier administrator's words.